**Q: What exactly do I ask Claude Cowork for when setting up customer interview outreach?**

The outreach exercise in Anthropic's guide "The Founder's Playbook: Building an AI-Native Startup" begins by giving Claude Cowork your validated interview target profile, which covers details such as job titles, company types and seniority levels. You then ask for three things:

1. A prospect list.
2. A personalized outreach sequence, in draft.
3. A tracking sheet with columns for outreach status, follow-up cadence and interview completion.

Once those are in place, the exercise has Claude Cowork run the coordination while you focus on preparing for the conversations themselves.